**Q: If our working group Lead likes my MCP spec change, can they approve it?**

No. A Lead's authority in a Model Context Protocol (MCP) group extends to group operations, such as meetings, agendas and group documentation. It does not include approving changes to the specification. What a working group Lead may do is sponsor a Specification Enhancement Proposal (SEP), provided that it falls within the group's scope. Sponsorship and approval are different things, so a Lead's support does not make your change part of the specification. Working group Leads are also expected to drive their group's proposals through the SEP process to resolution.